# Worked example: Claude Code on Microsoft Foundry with Entra ID and a custom deployment name

Priya uses PowerShell and wants the Claude Code CLI to use her team's Opus 4.8 deployment, `team-opus-prod`, in the Foundry resource `my-resource`. She authenticates with Microsoft Entra ID rather than an API key.

Her identity first needs a role on the Foundry resource. Either `Foundry User` or `Cognitive Services User` works, and the same requirement applies to a bearer token issued by Entra ID. She finds a role labeled `Azure AI User`, the earlier name of `Foundry User`, and has it assigned. Had neither role suited her, a custom role would have been an option.

Next she signs in and sets her variables:

```powershell
az login
$env:CLAUDE_CODE_USE_FOUNDRY = "1"
$env:ANTHROPIC_FOUNDRY_RESOURCE = "my-resource"
$env:ANTHROPIC_DEFAULT_OPUS_MODEL = "team-opus-prod"
```

Claude Code infers the model from the deployment name, and `team-opus-prod` is not a model ID such as `claude-opus-4-8`. She maps the two in `settings.json`:

```json
{
  "modelOverrides": {
    "claude-opus-4-8": "team-opus-prod"
  }
}
```

She leaves off the `[1m]` suffix. Opus 4.7 and later use the 1M token context window by default on Microsoft Foundry when the deployment can be matched to its model, as do Fable models, Sonnet 5 and later, and Haiku 5.5. On a Claude Code release before v2.1.287, Opus 4.7 and later and the Fable models needed the suffix and otherwise ran at 200K.

Finally she runs `claude` in her project directory. It picks up `CLAUDE_CODE_USE_FOUNDRY` and the other Foundry variables from her environment, and her first prompt opens the connection to the Azure resource.